`inferenceCredentialHelperTimeoutSec` and `inferenceCredentialHelperSilentRefreshEnabled` are Claude Desktop MDM keys that govern the credential helper. The first is an integer for the credential helper timeout, added in v1.8089.0 (2026-05-19). The second is a boolean that re-runs the helper for silent refresh, added in v1.10628.0 (2026-06-02). For local-file or bootstrap remote configuration, their JSON forms are `inference.credential.timeoutSec` and `inference.credential.silentRefreshEnabled`.

```json
{
  "inference": {
    "credential": {
      "timeoutSec": "<integer>",
      "silentRefreshEnabled": "<boolean>"
    }
  }
}
```